A consultancy's platform lead, Amara, knows her teams have created a few hundred skills, yet her nightly report from the Claude API shows exactly twenty every time. She suspects something was deleted.

The count comes from the default page size. On the beta List Skills endpoint (`GET /v1/skills`), the optional `limit` query parameter decides how many results fit on one page, and when it is omitted the value is `20`. Allowed values run from `1` up to `1000`. Amara can raise it so her whole collection is more likely to arrive in one response:

```bash
curl "https://api.anthropic.com/v1/skills?limit=1000" \
    -H 'anthropic-version: 2026-10-21' \
    -H "Authorization: Bearer $ANTHROPIC_API_KEY"
```

Because `1000` is the maximum, a larger collection still spans several pages, and she follows the `next_page` token to collect the rest.